**Telling a model which Agent Skills exist**

A developer adding Agent Skills support to an agent needs to let the model know what skills are available without loading their full content. The answer is a short entry per discovered skill: its `name`, its `description` and, optionally, its `location`, meaning the path to the `SKILL.md` file that defines the skill. These entries may be formatted as a bulleted list, JSON or XML, since any structured format works. Together they form the skill catalog, the first tier of progressive disclosure, the strategy of loading skill content in stages as it is needed.